Exposing the ext-apps library as a global inside an MCP app widget takes a rewrite of the bundle's final `export{...}` statement. A regex captures the export list, each `local as exported` entry becomes `exported:local`, and the entries are joined into `globalThis.ExtApps={...}`:

```typescript
.replace(/export\{([^}]+)\};?\s*$/, (_, body) =>
  "globalThis.ExtApps={" +
  body.split(",").map((p) => {
    const [local, exported] = p.split(" as ").map((s) => s.trim());
    return `${exported ?? local}:${local}`;
  }).join(",") + "};",
);
```

The file being rewritten is located with `require.resolve("@modelcontextprotocol/ext-apps/app-with-deps")`, where `require` comes from `createRequire(import.meta.url)`. The finished string goes into the widget through `.replace("/*__EXT_APPS_BUNDLE__*/", () => bundle)`. This is the server-side recipe in the `mcp-server-dev` plugin's `build-mcp-app` skill.